Someone who wants to ask questions about their business from inside Claude, and to have those questions go through Omni's semantic model, can find a plugin for that purpose in the Claude marketplace. It is called Omni Analytics, and its page is at claude.com/marketplace/plugins/omni-analytics, where the description and the names of its tools are shown.